**Five possible arguments, three mandatory: a Claude calendar tool**

A guest list and a repeat rule can be left out of a call to the calendar tool in Anthropic's Claude API tool use tutorial, while a title, a start time and an end time cannot. All five are declared as `properties` of a schema with `"type": "object"`, under the names `attendees`, `recurrence`, `title`, `start` and `end`. Being listed there does not make a field mandatory. That status comes only from `"required": ["title", "start", "end"]`, which sits beside `properties` at the top level of the `input_schema` for `create_calendar_event`.